A reporting tool at a chain of cinemas already runs on a key with the `read:org_audit` scope. Its developer would like to add a panel for the cases Anthropic sends, and asks what this key can see.

On Claude Platform, where the Safety Cases API (beta, part of the Compliance API) is available, a `read:org_audit` key can read Safety Cases and Safety Notices under two limits. It reads only its own organization's, and only if that organization has a parent organization.

Flagged messages, the messages a Safety Case is about, follow different rules. In some organizations, keys with `read:org_audit` can read them too, and so can keys with `read:compliance_user_data`. Some of these keys reach the flagged messages of every organization under their parent organization.

For sending a response, the scope is `write:compliance_review_cases`, which a Console Admin API key created while the API is available receives automatically.